**`BetaThinkingPrefixMismatchBehavior`**

`BetaThinkingPrefixMismatchBehavior` in the Claude beta Messages API sets what happens when a thinking block in `messages` fails the conversation check. A block fails that check when it was created in a different conversation, or when the messages before it have changed since.

```
BetaThinkingPrefixMismatchBehavior = "error" or "drop_block"
```

With `"error"`, the default, the request fails with a 400 error. With `"drop_block"`, the failing blocks are removed and the request proceeds, but the model no longer sees the reasoning that was dropped.